# Design note: one provisioning tool, two ways to call Create Workspace

**Goal.** Our tool creates Workspaces through `POST /v1/organizations/workspaces`, both on the Claude API directly and on Claude Platform on AWS.

**Shared parts.** Both calls use the same path, send `Content-Type: application/json` and `anthropic-version: 2026-10-21`, and carry a JSON body.

**Claude API.** The host is `api.anthropic.com`, and the API key travels as a bearer token:

```bash
curl https://api.anthropic.com/v1/organizations/workspaces \
    -H 'Content-Type: application/json' \
    -H 'anthropic-version: 2026-10-21' \
    -H "Authorization: Bearer $ANTHROPIC_API_KEY" \
    -d '{"name": "Workspace Name", "display_color": "#6C5BB9", "external_key_id": "ekey_01SDCCSbTxrXDpWc1phhtcfK", "tags": {"env": "prod", "team": "platform"}, "user_profile_id": "uprof_01SDCCSbTxrXDpWc1phhtcfK"}'
```

**Claude Platform on AWS.** The URL becomes `https://aws-external-anthropic.$AWS_REGION.api.aws/v1/organizations/workspaces`, and AWS SigV4 signing takes the place of the bearer header. These curl options do that work:

```bash
    --aws-sigv4 "aws:amz:$AWS_REGION:aws-external-anthropic" \
    --user "$AWS_ACCESS_KEY_ID:$AWS_SECRET_ACCESS_KEY" \
    -H "x-amz-security-token: $AWS_SESSION_TOKEN" \
    -H "anthropic-workspace-id: $ANTHROPIC_AWS_WORKSPACE_ID" \
```

**One body difference.** `external_key_id` selects a customer-managed encryption key (CMEK). It needs CMEK enabled for the organization and can't be detached or replaced once attached. On Claude Platform on AWS, the value for an AWS KMS key is the key's ARN, so the tool takes this value per platform.

**Errors.** The tool shows the operator the error code exactly as returned. Its list of known HTTP 400 codes includes the following, sorted here by the words in their names:

- Keys: `external_key_validation_failed`, `external_key_validation_timed_out`
- Profiles: `key_profile_mismatch`, `storage_profile_mismatch`, `user_profile_not_found`
- Requirements: `access_transparency_required`, `baa_confirmation_required`, `grant_required`
- Eligibility and policy: `organization_not_eligible`, `workspace_policy_violation`